Proving an agentic workflow end to end on a small partition of the codebase, then scaling it, comes last in a six-step sequence for AI-driven modernization. Five steps precede that run. A team defines the target end state, creates the certificate of conditions that changes must meet, sets the promotion policy that carries certified changes to production, puts the prerequisites in place (environment, CI/CD, review capacity and approvals), and builds and refines the agentic workflow. This ordering is the one Anthropic's forward deployed engineers give in their guide "How to prepare for AI-driven code modernization projects."